Priya maintains a tool that returns engineering documents to an AI assistant. To mark who an item is meant for, how important it is and when it last changed, she has been prefixing text with homemade tags like "FOR USER ONLY".

The Model Context Protocol (MCP) specification 2026-07-28 has a standard place for this metadata: annotations. Every content type in a tool result (text, image, audio, resource links and embedded resources) can carry optional `annotations` describing audience, priority and modification time. The format is the same one that MCP resources and prompts use. Priya can drop her tags and attach an object like this to a content item:

```json
"annotations": {
  "audience": ["user", "assistant"],
  "priority": 0.7,
  "lastModified": "2025-05-03T14:30:00Z"
}
```

Because annotations are optional, items that need no such metadata can leave them out.